`authorization_token` is the single body parameter of the Claude API's Update Session Resource endpoint, which belongs to the Managed Agents beta. It is a required string carrying the resource's new authorization token, with a minimum length of 1 and a maximum length of 4096. Only `github_repository` resources currently support having their token rotated.

```json
{
  "authorization_token": "ghp_exampletoken"
}
```